A creative practitioner may want to tell five common outcomes of a Delegation decision apart, choose more deliberately whether an audience will encounter AI-generated material in finished work, and match each personal AI touchpoint to the role it fills. These three abilities are the stated objectives of Lesson 7 in Claude Academy's "AI Fluency for Creative Work" course, which carries the title "AI roles as Delegation outcomes".